Can a security team run through the review process before automated safety monitoring flags anything real? In the Enterprise Frontier Safeguards beta, where your organization reviews, investigates and responds to potential policy violations called Safety Cases, that question goes to your Anthropic account team. They are your contact for these cases, so ask them whether your organization can get a test Safety Case.